**Approving a domain for Zoom Phone Smart Embed**

A developer who wants to approve a domain for Zoom Phone Smart Embed makes that change in the app's settings in Zoom Marketplace. Editing `.env` is not the way to do it. The Zoom Phone skill of the Zoom plugin for Claude (partner-built, in anthropics/knowledge-work-plugins) puts the point this way in its environment variable reference: "Smart Embed approved domains are configured in Marketplace app settings, not in `.env`."